**Which RTMS events a Zoom General App should select**

Whether a Zoom General App needs two RTMS events or four depends on webinars. An app that handles only meetings picks the start and stop pair for meetings when it adds its event subscription in Zoom Marketplace, and an app that also works with webinars adds the webinar pair:

- `meeting.rtms_started`
- `meeting.rtms_stopped`
- `webinar.rtms_started` (if using webinars)
- `webinar.rtms_stopped` (if using webinars)

These webhooks announce when an RTMS stream is ready and when it ends, as described by the Zoom plugin's RTMS webhooks reference in anthropics/knowledge-work-plugins.